**During CRM cleanup, a next step I typed myself stays put unless I approve a change, even if a newer email points elsewhere. Do I have that right?**

You do. The `crm-autopilot` skill in Anthropic's small-business plugin tells Claude not to overwrite an owner-set `hs_next_step`, the next-step field, just because a recent email suggests something different. Your value may reflect context the skill can't see, such as a phone call, a Slack thread or a private note. Claude is to show the current value, explicitly propose appending or replacing, and wait for approval. The skill's example proposal is: "wait for legal review" → "wait for legal review; then schedule pricing review." followed by "Approve?"